Who covers the quiet seconds in a Claude response, the API or the app? Either can. On the application's side, a screen-based product can show a status line with the name of the current tool, and a voice product can play a short spoken holding phrase as a tool call begins. On the Claude API's side, the same gap is addressed by the `display` field of the thinking configuration, which decides what streams while the model thinks.